Two Claude API requests, one that spells out the default effort level and one that leaves effort unset, are equivalent for prompt caching. Moving to a different effort level is another matter: the messages cache can be invalidated, and for some models the tool and system caches can be lost too. The request field involved is `output_config.effort`.